`create_webhook_trigger` is an action of Claude Code's `RemoteTrigger` tool, listed in the TypeScript Agent SDK's `RemoteTriggerInput` type. It attaches an event source, for example a GitHub event, to a cloud scheduled task that already exists, so that the event fires the task. Cloud scheduled tasks are Claude Code runs hosted in the cloud. The required `body` names three things: the source, the events and the task to fire. The action requires Claude Code v2.1.225 or later.